**I want to see how every case scored across all rounds of my Claude eval hill-climb. Do I need to add code to my runner for that table?**

You don't. The table is `trajectory/scores.tsv`, and the report builder generates it from the rounds' `results.jsonl` files. The full and lite builders derive it in the same way, so either one works.

Each case gets a row and each round gets a column. A cell holds that case's mean score on the primary metric for the round. The runner should not write this file. Since it is derived from the per-case results rather than maintained separately, it can't drift out of agreement with them.